**Surely advice printed in an API error is safe to follow?**

Years of habit say the error text knows best. A Claude API call from my Claude Managed Agents `limited` cloud sandbox failed with a restricted-network message that closed by recommending a sandbox with full network access. Any catch?

**Answer:** Yes, and it's a reason to ignore that closing line. Some of the Claude API's sandbox-restriction messages in Managed Agents (beta) end by suggesting full or unrestricted network access, but you shouldn't change the environment to `unrestricted` to get past them. Under `unrestricted` networking, whatever is inside the sandbox is able to leave it. Keep the sandbox `limited` and relocate the failing Claude API calls so they run outside the sandbox.